**I wrapped `${CLAUDE_PLUGIN_ROOT}` in escaped quotes for my hook's shell command. Surely I have to do the same in my plugin's MCP `args`?**

No, leave the quotes out. In a Claude Code plugin's MCP server configuration, every element of `args` is handed to the server as one argument, so the expanded path stays whole without quoting:

```json
{
  "mcpServers": {
    "db": {
      "command": "node",
      "args": ["${CLAUDE_PLUGIN_ROOT}/server.js"]
    }
  }
}
```

Your hook needed quotes because a hook `command` without `args` runs through a shell. For MCP servers, Claude Code substitutes `${CLAUDE_PLUGIN_ROOT}` and the other plugin path variables in three fields: `command`, `args`, and `env`. You can therefore use the variables for the executable, for its arguments, or for environment values passed to the server.